**Pricier than the top row at medium effort, again and again**

Repeated measurements have put one kind of Claude tier above the cost of the grid's top row at medium effort, and a measured migration found it roughly 7× the configuration that finally won. Such a tier is useful for learning what quality is reachable, less so for cutting spend. It therefore stays outside the model × effort grid as an extension, unless the workload-specific cost-plausibility screen indicates otherwise. This is the frontier tier, in lineups that have one above the default top row.